`performance-review` is a skill in the human-resources plugin of Anthropic's GitHub repository anthropics/knowledge-work-plugins, defined in the file human-resources/skills/performance-review/SKILL.md. It generates performance review templates and helps structure feedback, covering three kinds of document: self-assessments, manager reviews and calibration prep. Users invoke it as a slash command followed by an argument:

```
/performance-review $ARGUMENTS
```

The skill's argument hint is `"<employee name or review cycle>"`, so the argument is either the name of an employee or a review cycle.